**If I want Zoom Team Chat messages to show up under a person's name rather than a bot's, that's the Team Chat API with user OAuth, right?**

Yes. The Zoom plugin in Anthropic's knowledge-work-plugins repository calls this a user-type integration, and its Team Chat get-started guide ties it to the Team Chat API. Authentication is `authorization_code`, also labelled User OAuth. Requests go to the `/v2/chat/users/...` endpoint family, and the resulting messages appear as sent by the user. The alternative in the guide is the bot type, built on the Chatbot API, where messages appear as the bot instead. Auth and endpoints differ between the two types, so keep `authorization_code` paired with the `/v2/chat/users/...` endpoints.